**I'm designing a table of Claude Tag Bundle-to-Slack links. Is there a stable key for each link, or does it change over time?**

There is a stable one. The Claude Tag API (beta, Claude Enterprise organizations only) records each attachment of one Bundle to one Slack channel or Slack workspace as a Bundle target: `beta_claude_tag_bundle_target` on `beta/organization/claude_tag/bundles/targets`. The same Bundle paired with the same channel or workspace always has the same target ID, even after you detach and attach again.

Treat that ID as opaque. It is never the channel's or workspace's own ID, so store the Slack ID in its own column if you need it. Add a column for the Bundle ID too, since the target doesn't hold it and requests for the target need both IDs.